**A clean shell hides variables, not files**

Starting a local experimental worker from a newly opened shell protects one thing: the worker doesn't get the server API key of your self-hosted Claude Managed Agents server as a variable. Files remain as readable to the agent's commands as they are to you, and on the quickstart machine `.env` holds keys, which is why a disposable machine is preferable. In that shell, leave `ANTHROPIC_API_KEY` unset and export only what `cma-server-admin bootstrap` printed: `ANTHROPIC_BASE_URL`, `ANTHROPIC_ENVIRONMENT_ID` and `ANTHROPIC_ENVIRONMENT_KEY`.